VideoDB's connector for Claude, which lets Claude watch, search and edit videos, authenticates through browser sign-in. Its marketplace listing states that no API key is needed in chat. The listing also says how the work is paid for: processing uses the user's own VideoDB credits.